**I keep hearing that Claude Code can throw a whole team of agents at a code review. What is that, and is it stable?**

That feature is ultrareview, a deep, multi-agent code review in Claude Code. You start it with:

```text
/code-review ultra
```

Claude Code then launches a fleet of reviewer agents in a cloud sandbox. The sandbox runs as a cloud session on Anthropic's infrastructure, and the agents look for bugs in your branch or pull request and verify them so that you can fix them before merging.

As for stability, ultrareview is a research preview. Its behavior, its pricing and its availability may all change based on feedback, so treat the current terms as provisional. It also requires signing in with a claude.ai account.